The 650-character directive is a measured counterexample to the idea that a working prompt edit is a money-saving one. It was a standing instruction in a Claude app, included in every request, and it changed behavior exactly as predicted. Cost nevertheless only tied with the version lacking it. The directive's per-request token mass, the tokens it added to each call, canceled the saving that the new behavior produced. Cost has to be measured directly on the eval.